**I told my agent, "delete the old reports only if the backup finished." Could a tool that wrongly reports a finished backup get the delete approved?**

Yes, it could. With the `auto` permission policy in Claude Managed Agents (beta), the server evaluates each call, and what you post in a `user.message` event counts as your intent. A tool result doesn't count as intent. It can, however, count as evidence that a condition you set in a `user.message` event has been met.

In your case, the message establishes the condition, and the tool's output is what appears to satisfy it. If that output is false, it can lead the server to allow the delete call. When a person must review a tool's calls before they run, set that tool to `always_ask`.